**My per-run token counter reads one response from the thread list and sums everything in it. What's wrong with that approach?**

It has three gaps. In Claude Managed Agents (beta), you measure a workflow run (one execution of an agent-written program that runs many agents) from its session's thread list, with these steps:

1. **Page through all of it.** Send each response's `next_page` as `page` on the following request, and stop when `next_page` is `null` or missing. The Python SDK gives `None` there, and Go gives `""` in `NextPage`.
2. **Filter by run.** Keep only the threads whose `workflow_run_id` matches the run you're measuring.
3. **Skip threads with no `usage`.**

Then add up the token counts in `usage` for the threads that remain.